Triggering a Claude Managed Agents (beta) deployment by hand and then waiting for a run webhook leads nowhere, because manual runs emit none. Only runs fired by the cron schedule have their outcome (started, succeeded or failed) pushed as webhook events, under the types `deployment_run.*`. A handler can therefore follow a weekly job without polling for results. To hear that the deployment was created, updated, paused, unpaused, archived or deleted, the handler listens for the second family of types, `deployment.*`.